Daniel, a student building his first agent, added a function that should print a line before each file edit. The agent edits files happily, and the line never appears.

He is using hooks in the Claude Agent SDK: callbacks registered under an event name, optionally narrowed by a matcher pattern. When a callback stays silent, there are three things to inspect.

First is the event name, which must be correct and is case-sensitive. `PreToolUse` works; `preToolUse` does not. Second is the matcher, which has to fit the value that the event filters on. For `PreToolUse` that value is the tool name, as in `"Write|Edit"`, while `SubagentStop` filters on the agent type. Third is the turn limit: if the agent hit `max_turns`, hooks may not fire.

Daniel finds that he typed `preToolUse` in his options, and capitalizing the first letter makes his line print.